**Q: Drafting a message to our Anthropic account team so we can use user profiles with Claude in Microsoft Foundry. What details do they need from me?**

Assuming the deployment is hosted on Anthropic, send two identifiers: the Azure tenant ID of your Foundry resource, and the ID of the organization that creates your user profiles, which is an organization on the Claude API. The account team uses them to link the organization that holds your Foundry resource.

Then wait until they confirm the link. Only after that should requests carry the `anthropic-user-profile-id` header, since an ID from your Claude API organization returns a `400` while the link is missing.